A UX designer working on a note-taking tool for Zoom worries about the first-run experience. She does not want people sent out of their meeting to a browser tab just to grant the tool permission.

The Zoom Apps SDK, the JavaScript library for web apps in Zoom's embedded browser, handles authorization through In-Client OAuth with PKCE. The zoom-apps-sdk skill in the Zoom plugin of Anthropic's knowledge-work-plugins repository notes that this flow needs no browser redirect, which is the behavior she is after. Her developers still have setup to do in the Zoom Marketplace: the app needs OAuth credentials (Client ID and Secret), and the `authorize` capability requires the `zoomapp:inmeeting` scope. The skill warns that users must re-authorize if new scopes are added later. It includes an example in `examples/in-client-oauth.md` and points to the zoom-oauth skill for authentication flows.